An analytics engineer at a subscription box company reuses an Admin API key from another internal job to start labeling Claude projects by product line. The request is refused with `403`, and the error body contains no `details` object.

Labeling is done with project tags in the Claude Admin API, which are in beta and need the header `ce-project-tags-2026-10-09`. A `403` error with no error code means the Admin API key lacks the scope that the request needs. The way forward is an Admin API key that has that scope.

Before changing keys, the engineer confirms that `error.details.error_code` really is absent. A `403` that carries `ip_not_in_allowed_range` means something else: the request came from outside the organization's IP allowlist and has to be sent from an allowed address.